Covering the widest range of problems while carrying the least coordination overhead is the quality Anthropic cites when it names a first choice among five multi-agent patterns. The recommendation applies to most use cases rather than all of them, and it describes a beginning: teams should watch where the design struggles and move toward other patterns once particular needs are clear. In Anthropic's post on coordination patterns dated April 10, 2026, the pattern given this role is orchestrator-subagent.